Is the prompt cache actually being hit? A PHP application answers that from the Claude API response rather than from the request it sent. Logging the usage data for each call gives the evidence, and the Anthropic PHP SDK fields to record are `$message->usage->cacheReadInputTokens` and `$message->usage->cacheCreationInputTokens`.

```php
$message = $client->messages->create(
    model: 'claude-opus-5-6',
    maxTokens: 16000,
    system: [
        ['type' => 'text', 'text' => $longSystemPrompt, 'cacheControl' => ['type' => 'ephemeral']],
    ],
    messages: [['role' => 'user', 'content' => 'List the action items']],
);

error_log('read=' . $message->usage->cacheReadInputTokens
    . ' created=' . $message->usage->cacheCreationInputTokens);
```